Before asking for a merge, a company with a Claude Team or Enterprise plan and a Claude Console organization should find out whether the two already share a parent organization, where single sign-on (SSO) settings are stored. When they don't, a Team or Enterprise Owner can start a merge to bring the Console organization under the parent and its current SSO configuration. When they do, SSO is configured already. The sign of an existing link is being able to open platform.claude.com/settings/identity.